Regular expressions have piled up in a game studio's team-chat bot. One pulls out email addresses, another reads dates, and a third turns "30-minute" into an end time.

Tool use on the Claude API moves that conversion to the model. The developer defines `create_calendar_event` with an `input_schema`, a JSON Schema in which `title`, `start` and `end` are required while `attendees` and `recurrence` are optional. Take the message "Schedule a 30-minute sync with alice@example.com and bob@example.com on Monday, March 30, 2026 at 10am." With `claude-opus-5-6` and the Python SDK, the expected `input` in the `tool_use` block is:

```python
{'title': 'Sync', 'start': '2026-03-30T10:00:00', 'end': '2026-03-30T10:30:00', 'attendees': ['alice@example.com', 'bob@example.com']}
```

The end time reflects the stated duration, and both addresses arrive as a list. The message asked for no repetition, and the optional `recurrence` field is absent.